**Worked example: outgrowing six tools**

Priya's team runs a Claude Managed Agents environment of type `self_hosted`, meaning tool calls execute on their own machines. They started with the worker that ships in the `ant` CLI:

```sh
export ANTHROPIC_ENVIRONMENT_KEY=sk-ant-oat01-...
ant beta:worker poll --environment-id env_... --workdir /workspace
```

That worker offers `bash`, `read`, `write`, `edit`, `glob` and `grep`, and the list is fixed. Now the team wants the agent to call an inventory lookup tool of their own, so they must move to the SDK worker.

*Step one: pick the right layer.* The SDK's `EnvironmentWorker` also runs the built-in toolset by default. Adding or replacing tools goes through lower-level pieces. In Python, Priya creates an `AgentToolContext(workdir=, client=, session_id=)`, builds tools with `beta_agent_toolset(env)`, and passes the resulting tools to `tool_runner()`. A TypeScript team would call `betaAgentToolset(env)` at the same point.

*Step two: order the rollout.* She plans to set `always_ask` on the inventory tool. The SDK that serves a custom tool has to be upgraded before `auto` or `always_ask` is set on it, so the upgrade ships first.

*Step three: set file boundaries.* `AgentToolContext` keeps `read`, `write`, `edit`, `glob` and `grep` inside the working directory plus `allowed_roots`. The agent needs a product catalog at `/data/catalog`, so Priya lists it there, and she also lists it in `read_only_roots`, which makes `write` and `edit` refuse it. TypeScript spells these `allowedRoots` and `readOnlyRoots`, and Go uses `AllowedRoots` and `ReadOnlyRoots`. She notes in the ticket that the lists guard the file tools only, and that `bash` is not constrained by them.